A developer who wants to see which endpoints the Zoom Video Management API offers can find an inventory of them inside a Claude plugin. The inventory mirrors Zoom's official API Hub OpenAPI document for Video Management. It belongs to the partner-built Zoom plugin in the `anthropics/knowledge-work-plugins` repository on GitHub, where the plugin's rest-api skill keeps it as the file `references/video-management.md`.